For agents to join a collaborative browsing session that a customer has started, a developer embeds an iframe pointing at Zoom's agent address. Two attributes are set on the element, one for the address with the session's PIN and one for camera and microphone:

```html
src="https://cobrowse.zoom.us/agent?pin={PIN}"
allow="camera; microphone"
```

An iframe with these attributes is the agent view of the Zoom Cobrowse SDK, as described in the Zoom plugin in Anthropic's knowledge-work-plugins repository.